**Stopping new plugin uploads from going live automatically**

A Claude Enterprise team that wants new builds of an organization-owned plugin stored first and served later can choose the version members already have. That request holds the plugin on its current version, so later uploads stop being served automatically. The step is one-way: neither claude.ai nor the Plugins API can undo it, and any successful rollback or promotion has the same effect. This state is called a pin. It is set by `POST /v1/organizations/plugins/{plugin_id}` and appears on the plugin as `served_version_pinned: true`.